Enterprise Frontier Safeguards, abbreviated EFS, opened as a beta on November 23, 2026. It provided Zero Data Retention (ZDR) to eligible organizations that use Claude's most capable models. The launch covered Claude Platform, Claude Platform on AWS, and Claude Models on Google Cloud (Anthropic managed). One exclusion applied at the workspace level: a workspace on Anthropic-managed storage was not on EFS.